The `citations` field sits on each document block in a Claude Messages API request, and setting `citations.enabled=true` there makes Claude's answer include pointers to supporting passages. In Python the setting looks like this:

```python
{
    "type": "document",
    "source": {
        "type": "text",
        "media_type": "text/plain",
        "data": "The grass is green. The sky is blue.",
    },
    "citations": {"enabled": True},
}
```

Although the flag is written once per document, it has to be consistent: one request can't combine documents that have citations enabled with documents that don't.